**Q: Does Anthropic make the apps that show up in my Claude chat? And could I buy something through one of them?**

A third-party interactive connector comes from that connector's developer, and the developer is responsible for the content it shows. So when a third-party tool's live interface appears inside your Claude conversation, what you see in it is provided by whoever built the connector.

Buying is not possible there. Purchases through a connector's in-chat views aren't supported. You can use those views for things like checking off tasks or sending a message when the developer offers such actions, but not for making a purchase.